**Q: I ran both scVI and scANVI on my single-cell data. What's a quick way to eyeball how the integration turned out?**

Plot three panels side by side, each colored by batch. The scRNA-seq integration reference in the scvi-tools skill of Anthropic's bio-research plugin shows PCA for the data before integration, then one UMAP built from neighbors on `X_scVI` and another from neighbors on `X_scANVI`. Those two keys hold the models' latent representations in `adata.obsm`, and `sc` is scanpy:

```python
import matplotlib.pyplot as plt

fig, axes = plt.subplots(1, 3, figsize=(15, 4))

sc.pp.pca(adata)
sc.pl.pca(adata, color="batch", ax=axes[0], title="Before (PCA)", show=False)

sc.pp.neighbors(adata, use_rep="X_scVI")
sc.tl.umap(adata)
sc.pl.umap(adata, color="batch", ax=axes[1], title="After scVI", show=False)

sc.pp.neighbors(adata, use_rep="X_scANVI")
sc.tl.umap(adata)
sc.pl.umap(adata, color="batch", ax=axes[2], title="After scANVI", show=False)

plt.tight_layout()
```

The neighbors and UMAP are recomputed for each representation before its panel is drawn.